To state explicitly the input size at which Claude's Messages API should summarize a long conversation, a Python developer puts the number in the `value` field of a `trigger` whose type is `input_tokens`. The trigger belongs to the `compact_20260112` edit, which turns on threshold compaction. Because the feature is in beta, the request goes through `client.beta.messages.create` with the `compact-2026-01-12` beta. The example uses Claude Opus 5.6 and a threshold of 150,000.

```python
client = anthropic.Anthropic()
messages = [{"role": "user", "content": "Help me build a website"}]
edit = {
    "type": "compact_20260112",
    "trigger": {"type": "input_tokens", "value": 150000},
}
response = client.beta.messages.create(
    betas=["compact-2026-01-12"],
    model="claude-opus-5-6",
    max_tokens=16000,
    messages=messages,
    context_management={"edits": [edit]},
)
```